A vending-machine operator gets a daily restocking summary written by Claude. When the call fails, the script should fall back to a plain table. The developer used `except Exception`, which last week also swallowed a typo in her own formatting code.

A narrower catch exists. The Anthropic Python SDK raises a subclass of `anthropic.APIError` when it can't connect to the API and when the API returns an error response, meaning a 4xx or 5xx status. Catching that base class covers both situations.

```python
import anthropic

client = anthropic.Anthropic()

try:
    message = client.messages.create(
        max_tokens=1024,
        messages=[{"role": "user", "content": "Summarize today's restocking needs."}],
        model="claude-opus-5-6",
    )
except anthropic.APIError:
    print("Falling back to the plain table")
```

Should she later want to know more about a failure, two of the subclasses, `APIConnectionError` and `APIStatusError`, hold additional detail.